**Q: My async tool flow drops one of Claude's responses, and then I need to modify the last `user` message I sent. How do I edit it on a message thread?**

You can't edit it in place. A message thread (Messages API beta, header `message-threads-2026-08-12`) is append-only: a continue request adds new messages, and no later request can alter one already sent. Async tool handling does call for changing your most recent `user` message after a response that you leave out, so on a thread you do this by replaying. Make the change in your own copy of the conversation, then send that whole edited history in a new request with `"thread": {"type": "create"}`, including `system` and `tools`. Continue from the new response's `id` afterward.